# Checklist for a new tenant administrator in Claude for Government

A tenant administrator manages a tenant, the level that contains organizations, through the tenant portal.

- **Expect a single sign-in form on the web.** Release 2026.09.22.1 dropped the **Choose sign-in** page for tenant administrators and Primary Owners. Enter your work email and click **Continue** to go straight to single sign-on, if the tenant has it set up. **Email me a sign-in link** sits under that form.

- **Save the single sign-on settings with care.** For OIDC, release 2026.09.16.1 added a check of the Issuer against what your identity provider publishes. For SAML, release 2026.09.15.1 added further checks of the provider's signing certificate.

- **Test your own sign-in.** The Test sign-in button, added in 2026.09.16.1, is in the Single sign-on settings on the Identity and access page and runs your sign-in through the identity provider.

- **Learn the limits of directory sync (SCIM).** From 2026.09.16.1, SCIM refused to deactivate a tenant's last admin or an organization's primary owner until another admin is added or ownership is transferred. Deactivating a member who is not yet linked to their directory entry, or changing that member's email address, returns an error stating what to do first.

- **Use one key for activity across organizations.** Release 2026.09.11.1 let tenant administrators create, list, and revoke tenant-level keys on the **Compliance API keys** page under Settings. Such a key returns tenant-level activity plus the events of every organization. Release 2026.12.16.1 renamed the page **Admin API keys** where tenant usage keys (beta) are available.

- **Enforce hidden settings when needed.** Release 2026.09.16.1 made it possible to enforce, from the Admin Console, settings whose values are hidden after saving, such as Telemetry headers.